Claude Fable 5.2, the frontier model, was the wrong purchase for one research benchmark. Anthropic ran it at default effort on the Messages API over the 44 DeepResearch Bench II tasks scored for every model. It cost 4.3 times as much as Claude Sonnet 5.5 with no measurable gain in score. Against Claude Opus 5.5 it cost 2.9 times as much and scored 1.9 points lower. Measure what a more expensive model buys on your own workload before adopting it.